**Troubleshooting a Production Lens Audit**

These entries cover mistakes that can weaken a Production Lens Audit, the exercise in Claude Academy's AI Fluency for Creative Work course that examines how an AI tool affects the costs of a creative project.

**Problem: The audit lists only savings.**
The exercise calls for four kinds of effect. Go back and record what the tool lowers, raises, shifts and introduces. A list limited to what is lowered covers one of the four.

**Problem: The audit discusses "AI" as a whole, or the project as a single block.**
Narrow it to one specific AI tool, and map that tool's effects separately for each stage of the project.

**Problem: The tool's effects are described with no link to cost.**
Tie each effect to a constraint. In the Production Lens, Technological Complexity is the term for how technology acts on the production constraints of Time, Effort and Resources. For every effect you note, state which of the three it touches.

**Problem: The audit shows lower costs, and the conclusion drawn is that purpose and specificity now count for less.**
The course argues the reverse. When production constraints come down, the dimensions of the Value Lens, the course's other lens for analyzing a creative practice, matter more, not less. If baseline output is inexpensive to produce, the output alone does not set a piece apart. The difference comes from what the work is for and what makes it specific.